**Planning a SQL query in steps**

Writing SQL from a question involves several decisions: the tables involved, the join condition if there is one, the filter, and the output. Listing HR staff needs both `employees` and `departments`, a match of `employees.department_id` with `departments.id`, a filter on HR, and only the names returned. The average salary of people hired in 2022 needs just `employees`, a filter on the hire year, and an average of the salary column. The Claude Cookbook's Text to SQL guide (September 23, 2024) writes these decisions as numbered steps inside `<thought_process>` tags in its chain-of-thought examples for Claude.